Kenji's team uses Claude Platform on AWS. A friend at another company sent him a command for listing registered storage buckets, but it targets `api.anthropic.com` with a Bearer API key, and Kenji works with AWS credentials.

On Claude Platform on AWS, the beta List External Storage request goes to the regional AWS host and is signed with AWS SigV4, the signing scheme curl applies through `--aws-sigv4`, in place of the Bearer key:

```bash
curl https://aws-external-anthropic.$AWS_REGION.api.aws/v1/organizations/external_storage \
    -H 'anthropic-version: 2026-10-21' \
    -H 'anthropic-beta: efs-2026-10-01' \
    --aws-sigv4 "aws:amz:$AWS_REGION:aws-external-anthropic" \
    --user "$AWS_ACCESS_KEY_ID:$AWS_SECRET_ACCESS_KEY" \
    -H "x-amz-security-token: $AWS_SESSION_TOKEN" \
    -H "anthropic-workspace-id: $ANTHROPIC_AWS_WORKSPACE_ID"
```

The path and the version and beta headers match the Claude API form. Kenji supplies his region, access key ID, secret access key and session token, plus his workspace ID in the `anthropic-workspace-id` header.